A restaurant group's general manager learns from an annoyed customer that one location's Google listing shows details nobody on staff entered. He wants something watching those listings so that he does not hear about the next alteration at the host stand.

Falcon Guard is the Local Falcon feature that monitors Google Business Profiles for unwanted changes. The Local Falcon MCP server, a Claude marketplace plugin that connects Claude to a Local Falcon account, exposes it through six tools:

```
addLocationsToFalconGuard
pauseFalconGuardProtection
resumeFalconGuardProtection
removeFalconGuardProtection
listLocalFalconGuardReports
getLocalFalconGuardReport
```

For the manager, `addLocationsToFalconGuard` is the tool for putting his restaurants under Falcon Guard. Three tools pause, resume, or remove that protection. The remaining pair covers reports: `listLocalFalconGuardReports` lists them, and `getLocalFalconGuardReport` retrieves one.